**Letting Claude open web pages, on selected sites**

A purchasing team copies supplier pages into their Cowork tasks by hand. Their administrator would like Claude to open those pages itself while she decides which sites are in reach.

Claude Desktop v2.2553.0 (2026-09-17) added `builtinBrowserEnabled` for third-party (3P) deployments, which offers a built-in browser in Cowork and Code sessions. Three companion keys control which sites Claude may open in it: `builtinBrowserDefaultDomainPolicy`, `builtinBrowserAllowedDomains` and `builtinBrowserBlockedDomains`.

The default policy is `"allow"`. The `builtinBrowserAllowedDomains` list applies under `"block"`, so she sets that policy and lists the supplier domains. Since v2.9939.2 (2026-09-24), under `"allow"` Claude asks before each action on a site that Anthropic's site-safety list flags for confirmation. Sites that the site-safety list blocks stay blocked under either policy.